`suggestSkills` is an option of the next-steps plugin, and its default is `true`. It tells the suggester, the forked session that next-steps asks for likely next prompts, which skills and slash commands the current session has. That knowledge is what allows a suggestion such as `/code-review high`.

| Option | Default | What it does |
| --- | --- | --- |
| `suggestSkills` | `true` | Tell the suggester which skills and slash commands the session has |